During testing, a QA analyst files a bug against an Android app with embedded Zoom meetings: the indicator for Zoom's AI assistant is set once when the call opens and never updates afterward.

The fix is to listen for changes. The AI Companion reference in the partner-built Zoom plugin for Claude, from Anthropic's knowledge-work-plugins repository, shows how the Zoom Meeting SDK for Android reports them. The app passes an `InMeetingServiceListener` to `inMeetingService.addListener(...)` and overrides two methods. `onAICompanionActiveChanged(boolean isActive)` delivers the new active state. `onAICompanionFeaturesChanged()` takes no arguments, and it is the place to re-check features with `getAvailableFeatures()`.

```java
inMeetingService.addListener(new InMeetingServiceListener() {
    @Override
    public void onAICompanionActiveChanged(boolean isActive) {
        Log.d("AICompanion", "Active state changed: " + isActive);
    }

    @Override
    public void onAICompanionFeaturesChanged() {
        List<AICompanionFeature> features = aiController.getAvailableFeatures();
    }
});
```

Here `inMeetingService` is the `InMeetingService` and `aiController` is the `InMeetingAICompanionController`.